**When the object of a search may not exist**

A project to find new enteroendocrine cell types depends on there being any to find, and that dependence makes it high risk. Studying cell types that are already known but only partly understood is a lower-risk goal. Anthropic's Bio-Research plugin uses this contrast in its risk assessment skill to illustrate changing a project's scope in order to cut critical assumptions without giving up impact. The strategy is named "Reframe the Question".